**Flash cards: the AWS STS token used for Claude API federation**

These cards cover the token that an AWS workload presents to the Claude API under Workload Identity Federation (WIF). A federation rule is the Anthropic resource that maps matching tokens to a service account, and a federation issuer is the registered source of those tokens.

**Front:** Which credential does the workload exchange for Claude API access?
**Back:** An OIDC identity token signed by AWS.

**Front:** Which API issues it, and using what?
**Back:** AWS STS `GetWebIdentityToken`, using the workload's ambient AWS credentials.

**Front:** What does the token assert?
**Back:** The IAM identity of the caller.

**Front:** What is in the `sub` claim?
**Back:** The calling role's ARN, shaped `arn:aws:iam::<account>:role/<role-name>`.

**Front:** Which rule field matches that ARN?
**Back:** `subject_prefix`, inside the rule's `match` object.

**Front:** Where are `aws_account`, `org_id` and `principal_id` found?
**Back:** Under the `https://sts.amazonaws.com/` claim, together with any `request_tags` that the caller passed.

**Front:** How can a rule use those values?
**Back:** A `condition` written in Common Expression Language (CEL) can match on them for finer control.

**Front:** Which URL is registered as the federation issuer?
**Back:** The account's STS issuer URL, `https://<uuid>.tokens.sts.global.api.aws`. Each AWS account has a unique one.

**Front:** Where does the AWS console display that URL?
**Back:** In the **Get Token Issuer URL** field under **IAM > Account settings**, once outbound web identity federation is enabled.